**I'm working through the Python RAG notebook in the Claude Cookbook. How do I see which individual questions the summary-indexed version got wrong, instead of just the averages?**

Open `evaluation/csvs/evaluation_results_detailed_level_two.csv`. In the Claude Cookbook's retrieval augmented generation (RAG) guide, published July 2, 2024, the Level 2 step (Summary Indexing, where each chunk's heading, text and summary are embedded together) builds a pandas DataFrame with one row per question. Each row holds that question's retrieval precision, recall, mean reciprocal rank (MRR) and end-to-end correctness:

```python
df = pd.DataFrame(
    {
        "question": [item["question"] for item in eval_data],
        "retrieval_precision": precisions,
        "retrieval_recall": recalls,
        "retrieval_mrr": mrrs,
        "e2e_correct": e2e_results,
    }
)
df.to_csv("evaluation/csvs/evaluation_results_detailed_level_two.csv", index=False)
```

The `e2e_correct` column shows the missed answers. One message printed afterwards says `evaluation_results_detailed.csv`, but the file actually written carries the `_level_two` suffix.